**Q: The Zoom Meeting SDK on my CentOS box can't find `libxcb-image.so.0`. I can use the same package names as on Ubuntu, can't I?**

No, the names differ between the two distributions. The Zoom plugin's Meeting SDK Linux reference (anthropics/knowledge-work-plugins) covers these two missing XCB library errors together:

```
libxcb-image.so.0 not found
libxcb-keysyms.so.1 not found
```

On CentOS the packages are `xcb-util-image` and `xcb-util-keysyms`, installed with `yum`. On Ubuntu they are `libxcb-image0` and `libxcb-keysyms1`, installed with `apt-get`.

```bash
# Ubuntu
apt-get install libxcb-image0 libxcb-keysyms1

# CentOS
yum install xcb-util-image xcb-util-keysyms
```